`seenEventIds` is the one set shared by both loops of a lossless Claude Managed Agents reconnect. The history loop fills it, and the live loop consults it before calling the application's `handle(event)`. In TypeScript:

```ts
const seenEventIds = new Set<string>()
const stream = await client.beta.sessions.events.stream(session.id)

for await (const event of client.beta.sessions.events.list(session.id)) {
  if (!event.processed_at) continue
  seenEventIds.add(event.id)
  handle(event)
}

for await (const event of stream) {
  if (!('id' in event)) continue
  if (!seenEventIds.has(event.id)) {
    seenEventIds.add(event.id)
    handle(event)
  }
  if (event.type === 'session.status_terminated') break
  if (event.type === 'session.status_idle' && event.stop_reason.type !== 'requires_action') break
}
```

Only processed history events are added, and the set gates `handle()` alone, never the two breaks.